**How a PDF is sent decides its HIPAA eligibility**

Whether a PDF given to Claude falls within HIPAA readiness depends on its route. Sent inline in a request to `/v1/messages`, it is eligible; sent by way of the Files API, it is not. This distinction belongs to the Messages API's PDF support feature, which is also rated eligible for zero data retention under the Legacy arrangement and under Enterprise Frontier Safeguards (in beta).